**`subjectAltName` output in a per-host MCP tunnel domain check**

`subjectAltName` is the certificate extension that you print on each Docker Compose host when correcting the domain or ID of a Claude Enterprise MCP tunnel that uses your own server certificate:

```bash
sudo openssl x509 -in data/tls.crt -noout -ext subjectAltName
```

Run it from the deployment directory, in addition to the regular certificate check, and compare the printed names with the correct domain. A failed check means renewing your server certificate for that domain.